A brewery's inventory tool lives in one of several repositories under the same GitHub organization, and its developer wants access to Claude to depend on details such as the owning organization and the branch. He is unsure which details Anthropic can see.

They are in the identity token that GitHub Actions signs for the run. Alongside `iss`, `sub` and `aud`, the decoded token includes claims such as these:

```json
{
  "repository": "your-org/your-repo",
  "repository_owner": "your-org",
  "ref": "refs/heads/main",
  "sha": "abc123...",
  "workflow": "CI",
  "actor": "octocat",
  "event_name": "push"
}
```

Under Workload Identity Federation (WIF), a federation rule matches against the token's claims to determine which runs can trade it for a short-lived Anthropic access token and call the Claude API. To require the owning organization, he adds `"claims": {"repository_owner": "your-org"}` to the rule's `match` object.